# Design note: an environment for a desktop automation prototype

**Goal.** The prototype will let Claude fill in a LibreOffice spreadsheet from pages viewed in Firefox, using the computer use tool (`computer_toolset_20260801`) on the Claude API with Claude Opus 5.6 (`claude-opus-5-6`). The tool gives Claude screenshot, mouse and keyboard control of a desktop that the application operates.

**Requirement.** Computer use needs a sandboxed computing environment, so that Claude's interaction with applications and the web stays safe. A complete one has a virtual display, a desktop environment, applications, tool implementations and an agent loop.

**Graphical stack.** The display is a virtual X11 server provided by Xvfb. It draws the desktop that reaches Claude as screenshots and that Claude's mouse and keyboard actions control. A lightweight Linux interface runs on it, pairing the Mutter window manager with the Tint2 panel. Applications come preinstalled. Firefox and LibreOffice cover this task, and text editors and file managers are other typical examples.

**Starting point.** The prototype will build on Anthropic's reference implementation, `computer-use-demo` in the GitHub repository `anthropics/claude-quickstarts`, because it is already a complete working example. Its pieces map onto the requirement as follows:

| Need | Provided by |
|---|---|
| Environment suitable for computer use | The Dockerfile |
| Code that performs Claude's requested actions | The computer use tool implementations |
| Program that calls the Claude API and runs the tools | The agent loop, `loop.py` |
| Interface for the container, loop and tools | The web interface |

**Isolation.** The design follows the reference implementation, which runs all of the environment in a Docker container for security and isolation. The container's port mappings allow the team to watch the desktop and interact with it during a run.